**Installing ClaudeForFoundationModels**

`ClaudeForFoundationModels`, Anthropic's beta Swift package for using Claude through Apple's Foundation Models framework (OS 27 betas, Xcode 27 beta), installs as a package dependency. Add it to `Package.swift`:

```swift
dependencies: [
  .package(url: "https://github.com/anthropics/ClaudeForFoundationModels.git", from: "0.1.0")
]
```

In Xcode, the alternative is **File ▸ Add Package Dependencies…**, where you enter the repository URL. Next, list `ClaudeForFoundationModels` among your target's dependencies and import it next to Apple's framework:

```swift
import FoundationModels
import ClaudeForFoundationModels
```